Additions to a regulatory-legal profile carry through to other parts of the plugin. A newly indexed policy joins the set that `/policy-diff` uses when it matches new rules against the policy library, and comments affecting it get tagged in the comment tracker. A newly watched regulator is picked up by the next `/reg-feed-watcher` sweep, and its rulemaking feed becomes an accepted input to `/policy-diff`. These effects are described in `/regulatory-legal:customize`, a skill in Anthropic's claude-for-legal repository.